Context editing is a Claude API feature used through `/v1/messages` with `context_management`. It covers two kinds of edit, tool use clearing and thinking clearing, and both are applied in real time. Context editing is eligible for zero data retention (ZDR) under Legacy ZDR and under the beta Enterprise Frontier Safeguards ZDR (EFS ZDR). It is not eligible for HIPAA readiness.